For code on a Windows machine to find a sign-in made with the Claude Platform `ant` CLI, it should run where the sign-in happened. If you authenticated from the Linux environment on Windows, execute your programs there as well. That environment is Windows Subsystem for Linux, or WSL, and the CLI can be installed in it with the same command that serves macOS and Linux: `curl -fsSL https://platform.claude.com/install/ant.sh | sh`.